# Giving a large database time to update

A news publisher has accumulated well over a few gigabytes of session data from research agents on self-hosted Claude Managed Agents, running on Kubernetes. The developer handling the move to 0.20.0 worries that the deploy command will give up before the database finishes changing.

The server is upgraded through its Helm chart, from the top directory of the new release's extracted archive:

```bash
helm upgrade cma-server kubernetes/server/chart --namespace cma-server -f cma-server-values.yaml --wait
```

The new release runs a migration, a change to the database schema, before it starts the server. For a database larger than a few gigabytes, adding `--timeout 30m` makes Helm wait for that migration. The publisher's command becomes:

```bash
helm upgrade cma-server kubernetes/server/chart --namespace cma-server -f cma-server-values.yaml --wait --timeout 30m
```

The file `cma-server-values.yaml` is the copied server values file. It needs `release: 0.20.0` at the top level, or `helm upgrade` fails.